"Using Covariates in scVI" and "Separate Models + Integration" are two alternatives in the sysVI reference of the bio-research plugin's scvi-tools skill, matched to the strength of the system effect. The first suits moderate system effects:

```python
scvi.model.SCVI.setup_anndata(
    adata,
    layer="counts",
    batch_key="sample",
    categorical_covariate_keys=["system", "technology_version"]
)
model = scvi.model.SCVI(adata, n_latent=30)
model.train()
```

The second suits very different systems. It trains one scVI model per dataset, stores each latent space in `obsm["X_scVI"]`, and aligns them in an additional step with CCA or Harmony.